**One acceptance, two Anthropic documents**

Agreeing to Anthropic's Commercial Terms of Service has a second effect for customers of commercial products like the Claude API and Claude for Work. The same act of acceptance covers another document, the Data Processing Addendum (DPA). A customer asking how to sign the DPA therefore has the answer in the terms already accepted. The picture differs for anyone who reaches Claude through a third-party platform or service provider, because the terms of service of that platform govern their use in those cases.